**Q: In Anthropic's clinical-trial-protocol skill, what comes after the safety analyses in the statistics part of the protocol?**

Six more subsections follow. The clinical-trial-protocol skill, in Anthropic's life-sciences GitHub repository, writes the statistical content in Step 4, Clinical Protocol Operations and Statistics. Within Section 9.4, Statistical Analyses, the safety analyses are subsection 9.4.4, and the remaining subsections run in this order:

- 9.4.5 Baseline Descriptive Statistics
- 9.4.6 Planned Interim Analyses
- 9.4.7 Sub-Group Analyses
- 9.4.8 Tabulation of Individual Participant Data
- 9.4.9 Exploratory Analyses
- 9.4.10 Missing Data Handling

Baseline statistics therefore come directly after safety, and the handling of missing data closes Section 9.4.